Marisela runs engineering for a company whose customer support tool answers shoppers around the clock. Her worry is the busiest hours, when demand is high and a live product still has to respond. She wants to know whether there is a way to get more dependable access to computing capacity for software that is already in production.

Anthropic's answer is Priority Tier, which the company describes as delivering prioritized computational resources for production workloads. Anthropic says its AI experts will help customers with three things: optimizing costs, eliminating capacity concerns, and achieving more predictable availability during high-demand periods. The third of these matches Marisela's concern directly.

To take it further, she can go to Anthropic's Priority Tier sales contact page at https://claude.com/contact-sales/priority-tier, which invites visitors to meet with those experts, and bring her questions about cost, capacity and peak-period availability.